**Q: Lots of my HubSpot leads have no company attached, which is annoying. I do have Apollo connected, though. Can lead-triage fill the gaps, and will it burn my credits without asking?**

A: It can fill them, and it is told to ask first. When leads have no associated company and a lead-data connector (Apollo or Clay) is connected, the lead-triage skill in Anthropic's small-business plugin has an enrichment step that fills in industry and company size from each lead's email domain.

That enrichment is metered. The skill therefore tells Claude to say how many rows it would enrich and what that costs in credits, and to run it only when the owner says yes for that run. Nothing enriched is written back to the CRM from this skill.